"Qualified" is the zero data retention (ZDR) eligibility of the Claude API feature that enforces JSON Schema on tool inputs. Under these terms, what a developer sends as prompts and what Claude returns as outputs go unstored, whereas the JSON schema alone is held in a cache for as long as 24 hours after it was last used. Covered Models are subject to restrictions. The feature in question is strict tool use, turned on with `strict: true` in a tool definition.